Claude Security's continuous-scanning version, which follows repositories as code changes and tracks findings until they are fixed, was released in public beta. Anthropic announced it on October 21, 2026 for Claude Enterprise customers. Admins are the ones who enable it, and they do so in the admin console.